**A support agent that can close accounts for good**

Picture a Claude Managed Agents agent that receives relayed end-user messages and gains two new custom tools: one checks order status, the other permanently closes an account. The closure can't be reversed, and forwarded customer text by itself shouldn't trigger it, so its `permission_policy` should be `always_ask`. The same value fits any tool a person must approve. The status check has none of these traits. Provided your client honors `evaluated_permission` before it runs a call, that tool gets `auto`.